**`deniedModels` in Claude Desktop on 3P**

`deniedModels`, shown in the app as "Disabled models", is a managed-configuration key for Claude Desktop on 3P (third-party), available since version 20.10192.0. It takes an array of strings naming models that are off in Claude Desktop. A named model is off even when the `inferenceModels` list, which supplies the model picker's entries, includes it. Every other model stays available, new ones included. The key does not cover the Microsoft 365 add-in, Claude Code in a terminal, or sub-agents where an SSH host starts Claude Code through its own launcher.

```json
{"deniedModels": ["opus"]}
```